**Q: CondSCVI is mandatory for DestVI, correct? Can't go straight to the spatial model?**

Correct. In scvi-tools, CondSCVI (conditional scVI) is the reference model for DestVI, the method that estimates cell type proportions per spot in spatial transcriptomics data. The scvi-tools skill in Anthropic's bio-research plugin lists CondSCVI as "Required for DestVI workflow".

The order is fixed by how DestVI is built. CondSCVI is trained first, on the single-cell reference data with its cell type annotations. DestVI is then created from that trained model and trained on the spatial data. In the code below, `sc_model` is the trained CondSCVI model and `adata_spatial` holds the spatial data:

```python
spatial_model = scvi.model.DestVI.from_rna_model(
    adata_spatial,
    sc_model
)
```